An architecture firm on Claude Enterprise wants a TypeScript tool that shows its permission groups, reads its custom roles and handles spending caps. The developer plans to authenticate with an `sk-ant-admin` key, since that is what he used at a previous job.

Current SDK releases have the endpoints he needs under the beta accessor `client.beta.organization`:

- `.analytics` for the Claude Enterprise Analytics API
- `.rbac_groups` and `.rbac_roles` for role-based access control (RBAC) groups and roles
- `.spend_limits` for spend limits

The credential has to change, though. A Claude Enterprise organization calls these endpoints with a scoped key, not an `sk-ant-admin` key. The organization's primary owner creates that key in claude.ai and gives it the scopes that match the calls. For reading custom roles, the scope is `read:members`, so the developer should include it in his request to the primary owner.